The set of `github_repository` entries given at creation fixes which repos a Claude Managed Agents (beta) session has. Those repositories stay attached for as long as the session lives. Adding one, dropping one or swapping one for another means creating a new session with a different `resources` list. The credential is the exception: a mounted repo's `authorization_token`, its GitHub Personal Access Token, can be rotated while the session runs.